Sofia, a solo developer, expected her Monday morning backlog summary and found nothing. The automated job had been switched off, with a notice about credits, though she never touched it.

Her job is a Claude Code cloud scheduled task, a saved prompt that runs automatically in the cloud (research preview). If a task's model requires usage credits on the account's plan, claude.ai can skip the next run and turn the task off with a usage credits notice.

She resolves it from the task's detail page, reached by clicking the task at `claude.ai/code/routines`. There are two options:

* Turn the task back on, which means it uses usage credits.
* Change the task's model first, then turn it on.

If Sofia wants a different model, the order matters: she changes the model before she turns the task on.